Tomás designs board games on his own and has two questions this morning. He wants to see the freshest posts in one Reddit community he follows, and he wants to find mentions of his game anywhere on Reddit, including communities he has never visited.

Reddit MCP Buddy, a plugin for Claude Desktop listed in the Claude marketplace, covers both. For the first question, it can browse any subreddit (a Reddit community) with four sorting options: hot, new, top and rising. Tomás would choose new for this job and could switch to hot, top or rising for a different ordering.

For the second question, the plugin can search Reddit content across all communities, so he does not have to guess where the discussion is. Its tool list includes `browse_subreddit` and `search_reddit`.